The **Disable** action on the Claude Console's API keys page (`platform.claude.com/keys/api-keys`) stops a Developer API key in a way that can be undone. While the key is off, the Admin API reports its `status` as `"inactive"`. Clicking **Re-enable** brings it back, and `status` then reads `"active"`. One exception applies: re-enabling is blocked for as long as the **Allow creating new API keys** setting, which an organization admin controls, is turned off.